Setting up and running an AI usability test from a Claude chat is served by a group of named tools. For a design there are `prepare_design_snapshot` and `check_design_snapshot`; for the test itself, `propose_usability_test`, `launch_usability_test` and `relaunch_usability_test`; for its progress and outcome, `get_test_status` and `get_test_results`. These tools belong to TheySaid, a usability testing plugin in the Claude marketplace.